**Why the `.heapsnapshot` file stays private**

The `.heapsnapshot` file is the JavaScript heap snapshot written by Claude Code's `/heapdump` command. Don't share it, and don't attach it to a public issue. It includes names from your data, such as file names. If you added `--with-text`, or if you use a Claude Code version earlier than v2.1.359, the file also contains your full conversation and credentials.